Does the Okta federation configuration change when a team sends it programmatically instead of typing it into a form? It does not. For Claude API Workload Identity Federation, the issuer values and rule values stay the same in the Claude Console wizard and in requests to the Admin API. The person doing the work needs Claude Console permission, within their Anthropic organization, to create three kinds of resources: federation rules, federation issuers and service accounts.